`/claude-api latency-optimize` keeps two amounts of money apart. The budget for measuring is what may be spent on Claude API runs to time changes. The cost limit per task is how much more each task in the application may cost once a change is adopted. Naming the first does not set the second. Unless the user names a per-task limit or says speed at any price, the limit is no extra cost.